Registering an identity provider with Anthropic does not say which of its JWTs get Claude API access or what they may do. Something must state the claims a JWT needs, the service account it then acts as, and the OAuth scope and lifetime of the resulting token. In Workload Identity Federation, those choices live in the object linking issuer to service account: the federation rule, identified by an `fdrl_` prefix.